**I maintain an open source project, and my Claude Code GitHub Action review works on my own branches but never on outside contributors' PRs. What did I misconfigure?**

Probably nothing, if those contributions come from forks. On public repositories, GitHub withholds secrets from workflow runs triggered by fork pull requests. A review workflow built on the Claude Code GitHub Action authenticates with a secret, such as `${{ secrets.ANTHROPIC_API_KEY }}`, so the review runs only on pull requests opened from branches within the same repository. Your own branches qualify because they live in the repository, whereas a contributor's fork does not. The restriction comes from GitHub's handling of secrets on public repositories.